**Where the `skill_id` value comes from**

A message request that uses a custom skill, meaning one you uploaded yourself, needs a `skill_id`, and that value is handed back at upload time. It is the `id` field of the object returned by `client.skills.create` in the Anthropic Python SDK. The same object reports the readable name as `display_name`, the newest version as `latest_version_id`, the creation time as `created_at`, and a `source` field. All five appear in the Claude Cookbook's October 15, 2025 tutorial on custom Skills.

```python
skill = client.skills.create(display_name="My Skill", files=files_from_dir("path/to/skill"))
print(skill.display_name, skill.latest_version_id, skill.created_at, skill.source)

container = {"skills": [{"type": "custom", "skill_id": skill.id, "version": "latest"}]}
```